A marketer thinks about posting an advertisement for his unrelated newsletter in the issue tracker of a popular code repository, and a frustrated colleague wants to add an angry rant beside it. Both wonder whether anyone would answer.

In Claude Cookbooks (anthropics/claude-cookbooks on GitHub), they might get no reply at all. The code of conduct in the repository's Issue & Contribution Guidelines says the maintainers expect all contributors to be respectful and constructive. It adds: "Issues that are spam, off-topic, or violate community standards may be closed without response." The advertisement risks being treated as spam or off-topic. If the colleague has a real bug behind the frustration, she can write it up respectfully as a bug report.